**Decision guide: is the Free plan enough for Claude's voice mode?**

Voice mode lets a person speak with Claude. Anthropic's update of July 23, 2026 was released in beta, and a few questions settle which plan covers a given need.

**Can I get the update on my device?** The beta was released for all chat users on mobile, desktop and web. Users on the Free plan are included, on any of those three platforms.

**How many connected tools do I want to use?** Connected tools are services linked to Claude, with Gmail and Slack as Anthropic's examples, and voice mode can reach them. If one tool is enough, such as Gmail alone, the Free plan covers it. Using both Gmail and Slack means two tools, which is over the Free limit of one. Paid plans give voice mode access to all of a user's connected tools.

**Which model do I want to talk to?** Claude Haiku is the model that comes with the Free plan. Anyone who wants Claude Sonnet or Claude Opus in voice mode needs a paid plan, which adds both.

**Do I need a particular language?** This question does not call for a paid plan. The Free plan includes every language available in voice mode.

The choice therefore rests on two needs: a model other than Claude Haiku, or more than one connected tool. Either one requires a paid plan.